**Preserved-thinking fixes: which ones need an eval**

Preserved-thinking fixes stop an application from editing history in ways that invalidate `thinking` blocks on models such as Claude Fable 5.2. Most preserve behavior, since they change how history is carried and leave what the model is told alone. Three kinds are exceptions and need an eval:

1. Replacing a compaction scheme.
2. Choosing to drop thinking at a boundary.
3. Changing what Claude is told or trusts, such as moving a file out of `system` or sending fewer reminders.